Ready to begin incident cleanup, a developer at a board-game publisher opens the settings page for the link between Claude and the order system, and a list she expected isn't there.

The page belongs to an MCP tunnel in Claude Enterprise, and what it displays decides which procedure comes first. Three signs send the team to the response for a research preview tunnel before the compromise response:

- The page shows a **Beta** badge.
- The page shows a **Beta token**.
- The page has no **Connect tokens** section.

Any one of them is sufficient. Her page lacks **Connect tokens**, so the research preview steps come first. There is one exception: a team that arrived at the compromise response because the research preview steps sent it there skips this detour and carries on.